**Q: Dates and output format are sent as quoted text, so I can declare them as `String` in a TRES Finance export query, right?**

No. The `tres-report-create` skill in the TRES Finance plugin for Claude Code gives exact GraphQL variable types, and a wrong one returns HTTP 400 with no report created.

| Variable | Type |
|---|---|
| `exportFormat`, `exportName`, `currency` | `String` |
| `outputFormat` | `ReportOutputFormat` (not `String`) |
| `timestamp_Gte`, `timestamp_Lte` | `DateTime` (not `String`) |
| `identifier_In`, `children_Asset_AssetClass_In`, `children_BelongsTo_In` | `[String]` (not `[ID]`) |

The values themselves still look like text: `"CSV"` or `"XLSX"` for `outputFormat`, and an ISO 8601 value such as `"2025-01-01T00:00:00Z"` for the timestamps.